`"type": "custom"` marks a developer-defined tool in the `tools` list of a Claude Managed Agents agent. The entry has a `name`, a `description`, an `input_schema` object made of `type`, `properties` and `required`, and a `permission_policy` of its own. In this Python example, `run_tests` requires a string `test_path`:

```python
{
    "type": "custom",
    "name": "run_tests",
    "description": "Run the test suite",
    "input_schema": {
        "type": "object",
        "properties": {
            "test_path": {"type": "string", "description": "Path to test file"}
        },
        "required": ["test_path"],
    },
    "permission_policy": {"type": "auto"},
}
```

Under `auto`, a call can pause for approval; answer `deny` when nobody is watching.